Daniel is designing a table for an admin screen and needs to decide which columns a dream can fill. So far he has been sketching fields from memory.

The example response of the Claude API's beta List Dreams endpoint, `GET /v1/dreams`, shows what each dream object carries. Its `type` is `"dream"`. Identity and state come from `id` and `status`, which the example shows as `pending`. Three timestamps appear: `created_at`, `ended_at` and `archived_at`. An `error` object holds `message` and `type`, and a `model` object holds `id` and `speed`. The remaining fields are `inputs`, `outputs`, `instructions`, `output_behavior`, `session_id` and `usage`.

A compact admin table could show `id`, `status`, `created_at`, `ended_at`, `model.id` and `error.message` for each entry in `data`.